**Does Claude on Microsoft Foundry take images, or do I have to send those calls somewhere else?**

Keep them on Foundry. Vision, Claude's ability to interpret and analyze images, is available on Microsoft Foundry through the Messages API, and it covers all Claude models. In the Messages API vision is always on, so no activation step comes first and no special model is needed.

Supply each picture as an `image` content block. The supported file types are JPEG, PNG, GIF, and WebP. Where your use case allows, place the image before your text question, which is the recommended structure, although images after or between text still perform well.